**Attributing usage to people**

A finance analyst splits AI usage across departments and has been matching timestamps against a staff roster to guess who made each request in Excel. A few model calls resist every match.

When the Claude for M365 OpenTelemetry collector is delivered by an administrator-managed settings document, such as the one Claude for Government delivers, guessing is mostly unnecessary. Each turn's spans and log records name the signed-in member as `user.email` and `user.account_uuid`. With a Claude for Government sign-in, they also name the organization as `organization.id`. The analyst can group on either member attribute.

One exception will leave rows without a person: a model call that Claude makes while running a tool is reported with the model and token counts only. Those calls carry no member or organization attribute to group on.